**API key for an MCP server**

An API key is a long password for an MCP server, and Claude sends it as a secret with every request to that server. You generate it once and store it where the MCP server can read it. Python's `secrets.token_urlsafe()` function is one way to create it:

```python
import secrets

print(secrets.token_urlsafe())
```

The person who sets up the MCP server in the Claude app or in Claude Code enters that key.